A fetched document can be much bigger than expected: a 500 kB research paper PDF comes to roughly 125,000 tokens, and fetched content that joins the conversation context is billed at standard token prices. Developers using the Claude API's web fetch tool can guard against such accidental token consumption by capping the content at a level that suits the task and the budget. The parameter for that cap is `max_content_tokens`.